Old traffic recorded on a model that has no preserved thinking will pass a Claude API prefix test regardless of how the application edits its history. The check works by verifying a conversation record carried in each thinking block, and blocks from such a model do not carry one. Record the test conversations on the model being migrated to instead. To confirm which models produced a capture, read the model ids in the output of `drop_block_probe.py`, the script that replays it.